**Testing a server that uses official MCP extensions**

A Model Context Protocol (MCP) server may rely on an official extension such as Skills, Tasks, Events, Enterprise-Managed Authorization or MCP Apps, and its developer needs a testing tool that handles more than the base protocol. Another developer may want to import, compare or check HTTP servers from their Server Cards (SEP-2127). The MCP Inspector (`@modelcontextprotocol/inspector`) covers both needs. For MCP Apps, the place where rendering happens is the web client.